**What does `Each tunnel has its own domain` mean in my MCP tunnel setup log, and how do I clear it?**

It points at the tunnel ID or tunnel domain. For an MCP tunnel in Claude Enterprise, have an Owner open the tunnel's page in claude.ai from **Organization settings > Tunnels**, and compare both values with your configuration. On Helm they're `tunnel.id` and `tunnel.domain`. On Docker Compose they're `TUNNEL_ID` and `TUNNEL_DOMAIN` in `.env`.

If one differs from the page, correct it and run setup again.

Both values can also match while the error persists. In that case setup stored a wrong value, and the stored one is what needs fixing. Follow the procedure for correcting the wrong tunnel domain or ID.